The on-demand compaction beta, `compact-2026-09-04`, supplies the append-only form for two compaction shapes on the Claude API: keep-tail, which summarizes older turns and retains recent ones verbatim, and background compaction. Append-only means nothing already sent is changed, which is what preserved thinking requires on models like Claude Fable 5.2 and Opus 5.5+. A product that does not use this beta has no natural append-only version of either shape. Availability is limited to particular models and platforms, so confirm it before relying on the beta.